On Windows, a global npm update of Claude Code that stops with `ENOTEMPTY` couldn't move the old package directory aside, so that directory and any leftover temp directories must go before you reinstall. Check whether the `npm error path` line falls under the folder that `npm root -g` prints. When it doesn't, remove the directories listed in the error itself. When it does, a single PowerShell `Remove-Item` call covers both targets:

```powershell
Remove-Item -Recurse -Force "$(npm root -g)/@anthropic-ai/claude-code", "$(npm root -g)/@anthropic-ai/.claude-code-*"
```